**SEP-2149: charter requirement and location for MCP groups**

SEP-2149 (Final, created 2025-01-15) requires every Model Context Protocol (MCP) Working Group and Interest Group to maintain a charter that follows its template structure. The charter is an MDX file stored at `docs/community/<group-name>/charter.mdx` in the modelcontextprotocol repository, and it is also added to the `docs/docs.json` file. Groups can start from the copyable template published at `docs/community/charter-template.mdx`. The SEP documents the accepted design, and changes that came after finalization do not appear in it.